**Launch a sandbox, move on, and let it send the stop**

Handing each work item to a fresh sandbox changes who is responsible for stopping it. The poller loop in self-hosted Claude Managed Agents (beta) is finished with the item right after the launch, while the session's work continues elsewhere. The worker inside the sandbox therefore must post the stop when that work ends. Running `ant beta:worker run` there covers it, as does calling `handle_item()` (TypeScript: `handleItem()`; Go: `HandleItem()`). On the poller, set `auto_stop` (TypeScript: `autoStop`; Go: `AutoStop`) to false.